Last week a marketing assistant at a gym chain asked the company's chatbot provider, Palmate, to alter how the bot greets new members. Her manager now wants to know where that ask stands before a Friday meeting, and she needs a way to find out.

She can check from Claude. The Palmate plugin in the Claude marketplace provides a command that checks the status of the user's Palmate change requests:

```
/request-status
```

A change request is an ask sent to Palmate for a change to a bot or project. The plugin splits the work between two commands: `/change-request` asks Palmate for the change, and `/request-status` checks the status of those requests. Since her request has already been made, `/request-status` is the one she runs to answer her manager.